**Q: I got the 1099 prep package and there's a lot in it. Which parts matter most?**

The tax-season-organizer skill in Anthropic's small-business plugin singles out two parts as carrying the most weight. The first is the missing-W-9 action list, because missing W-9s block filing and the deadline is January 31. The second is the payment processor note. A contractor paid only through PayPal or Stripe may already be getting a 1099-K, so the accountant has to decide whether a 1099-NEC is also needed for that person. The skill keeps the full structure of the package in `reference/output-formats.md`.